**Letting the Go SDK run the back-and-forth with tools**

An inventory assistant written in Go has to keep a conversation going while Claude calls tools, until an answer comes out. That cycle can be written by hand, but the Anthropic Go SDK recommends its automatic alternative, the beta tool runner named `BetaToolRunner`. Using it takes two import paths: `github.com/anthropics/anthropic-sdk-go/v2` for the main package and `github.com/anthropics/anthropic-sdk-go/v2/toolrunner` for building the tools. Hand-written loops remain the option for human approval of a call, custom logging or conditional execution.